Claude Tag can build charts in Slack without any connection, because channel history is itself data. In a triage channel, for example, it can chart request volume. It can also chart how long requests waited for a first reply. A data warehouse connection such as BigQuery or Snowflake is required only when the chart depends on querying warehouse metrics, and these history-based charts do not.